A developer whose team already builds with Claude wonders whether Zoom has published any example code that brings Claude into meetings or chat. According to the list of official Zoom repositories in the Zoom plugin for Claude (in Anthropic's knowledge-work-plugins repository), two samples name Claude in their descriptions. For meetings there is `meetingbot-recall-sample`, a meeting bot built with Recall.ai and Claude, filed under the Zoom Apps SDK heading. For chat there is `zoom-chatbot-claude-sample`, described as "Anthropic Claude in Team Chat" and filed under Team Chat & Chatbots. The choice follows the Zoom surface she is targeting: a bot for meetings points to github.com/zoom/meetingbot-recall-sample, and Claude in Zoom Team Chat points to github.com/zoom/zoom-chatbot-claude-sample.